The data retention exemption lets Covered Models, the models that require data retention, run under a vendor's Legacy zero data retention (Legacy ZDR) for a company that Anthropic approved through that vendor's link. The company accepts no terms for it and tells the vendor that it is approved. The exemption takes effect once the vendor moves the company's requests, so the company asks the vendor when that is done. It applies only if the vendor has Legacy ZDR and has completed its own steps with Anthropic.